In Anthropic's Small Business plugin, the `build-agent` skill writes new skills that include approval gates, meaning points where the skill pauses for the owner's permission. It also limits how many gates Claude should add. The rule is "Do not gate every step," and the stated reasoning is that nine approvals is worse than doing the task by hand. Gates still belong on steps that send, spend, publish or delete, and on steps where the owner hesitated. The remaining steps are left to run.